A bucket that a catering company hosts appears under **Storage destinations** in the Claude Console, yet the admin of an event-quote generator can't choose it for the caterer's workspace. He suspects a browser glitch and keeps refreshing.

Refreshing won't help. With Enterprise Frontier Safeguards (EFS) on Claude Platform, a customer's bucket can't be selected for a workspace until **Test setup** passes, and this admin left the **Connect storage** dialog box before running the test.

The way back in is **Finish setup**, beside the bucket. After the caterer confirms that it ran the setup, he clicks **Finish setup** and then **Test setup**. If the bucket is in Google Cloud Storage, he waits 10 minutes after the confirmation for the grants to take effect. Once the test passes, the bucket can be selected for the workspace.